**Avoiding middling scores like 6**

Middling scores such as 6 on a 1 to 10 scale are a default to guard against when an AI model grades the outputs of a prompt. The remedy given in Claude Academy's course on Claude with Google Cloud's Vertex AI is to make the grading request broader than a single number. A model grader that must also supply strengths, weaknesses and reasoning next to the score is pushed into a more thoughtful evaluation.